Field technicians use a tablet app that writes long repair guides, and patchy coverage often drops the connection three quarters of the way through. The app throws away the text and starts over, so the technician waits for paragraphs they have already read.

With Claude 4.5 and earlier models on the Messages API, a streaming request broken by network issues, timeouts or other errors can be resumed from the point of interruption. This saves re-processing the entire response. The app keeps what it received and sends a new request that includes it as the beginning of an assistant message.

Limits apply. Tool use and thinking blocks cannot be partially recovered; streaming resumes from the most recent text block. An interrupted stream with structured outputs or strict tools should be discarded and the request sent again. Claude 4.6 and later models also support capture and resume, but place the partial response in a user message.